**Q: I launched Claude Code with bypass permissions and then switched to plan mode. Plan mode will still check with me before touching anything, right?**

Don't count on that. When a Claude Code session was started with bypass permissions (the `bypassPermissions` permission mode), plan mode won't ask before most edits or commands. Claude Code warns about this directly:

```
Session was started with bypass permissions, so plan mode won't ask before most edits or commands
```

What matters is how the session was started. Being in plan mode doesn't restore the prompts for most file edits or commands in such a session. If you want Claude Code to ask before acting while you plan, start a session without bypass permissions and use plan mode there.